**Q: I've negotiated for years and often just drop in our house clause. I assumed the claude-for-legal IP review would do the same and swap whole clauses. Does it?**

Not by default. The `/ip-clause-review` skill in Anthropic's claude-for-legal repository (ip-legal plugin) tells Claude to edit at the smallest possible granularity, reasoning that a redline is "a negotiation artifact, not a rewrite." In its view, wholesale clause replacement is aggressive, forces the counterparty to re-read the entire clause, and discards the parts of their drafting that were fine. Surgical edits, such as striking a word, inserting a phrase or restructuring a subclause, signal "we have specific asks" and are faster to read, understand and accept.